Priya maintains a small recipe-lookup MCP server and wants it listed under her own domain's name. She has uploaded her proof file, but every login attempt fails, and she keeps retrying without changing anything.

What she needs is a check of the well-known endpoint before running `mcp-publisher login http` against the official MCP Registry (currently in preview). The Registry fetches `https://<domain>/.well-known/mcp-registry-auth` with `Accept: text/plain` and `User-Agent: mcp-registry/1.0`. It needs `200 OK` with no redirect, a body of at most 4096 bytes holding the proof record, and a finished request within 10 seconds. The address must be public and reachable from Google Cloud.

She can imitate the request, ideally from another network:

```bash
curl -sS -o - -w '\n%{http_code}\n' \
  -H 'Accept: text/plain' \
  -A 'mcp-registry/1.0' \
  https://example.com/.well-known/mcp-registry-auth
```

The body should read `v=MCPv1; k=...; p=...`.